A working tree can move on after a patch has been built against a recorded revision, so a patch that fails to apply cleanly is not necessarily a bad one. For that reason the Claude Security plugin for Claude Code keeps such a patch and reports the failure rather than discarding it. Whether each written patch still applies is tested with `git apply --check`, without modifying the user's repository, and the outcome is recorded by `patch_artifacts.py`.